Raising `streamIdleTimeout` alone is not enough on Node.js. That option changes how long the Anthropic TypeScript SDK tolerates a Claude API stream with no data, but Node's `fetch` keeps its own 5-minute limit regardless. The second limit is lifted by importing `Agent` from undici (version 7), giving it a matching `bodyTimeout`, and supplying it through `fetchOptions.dispatcher`.

```typescript
import { Agent } from "undici"; // version 7

const fifteenMinutes = 15 * 60 * 1000;
const client = new Anthropic({
  streamIdleTimeout: fifteenMinutes,
  fetchOptions: { dispatcher: new Agent({ bodyTimeout: fifteenMinutes }) }
});
```